A question about a Claude account held through a university's partnership is best directed to someone at that university. For accounts on the Claude for Education plan, the route that Anthropic encourages is for the user to take the question to the administrator or administrators at their own institution.